**Worked example: from an observation about expense reports to a testable hypothesis**

Anthropic's Founder's Playbook for AI-native startups tells founders in the Idea stage, the validation phase before building, to get specific before they get moving. It illustrates the advice with two statements about the same subject.

*Observation:* "People struggle with expense reporting"

*Testable hypothesis:* "Finance managers at mid-market companies spend four-plus hours a week reconciling submissions because their current tools don't integrate with their accounting software"

The second statement adds a who (finance managers at mid-market companies), a cost (hours of reconciliation every week) and a cause (tools that lack an accounting integration). Each of those parts can turn out to be true or false.

The playbook's standard for a "real and specific" problem asks for similar detail. A founder must be able to name exactly who experiences the problem, how often they meet it, how severely it affects them and what they currently do about it. The bare observation names none of these.

With the hypothesis written, the founder can take up the playbook's four Idea stage questions in roughly their given order. The first asks whether the problem is real, specific and frequent enough to build around, and the second asks who exactly has it and whether that is a market. The third looks at whether others are solving it, how and how well. The fourth asks what a solution would need to do and whether the idea does it. Together they settle "Is this worth building?"

If the founder has a working prototype, the playbook does not count it as proof that the problem is real. It is a prop for pressure-testing the idea in conversations with potential users, here the finance managers, and the conversations supply the evidence.